**Worked example: mapping a brand review to Helium 10 plugin tools in Claude**

Suppose that a brand manager wants to review advertising, profit and stock in Claude. The Helium 10 plugin, found among the Claude marketplace's plugins, gives direct access to Helium 10 data there. Its listing covers the analysis of campaign performance and profitability, along with keyword and ASIN (product identifier) queries and insights from listings and rank tracking. The steps below match each question to listed tools by name.

**Step 1: campaigns.** The manager asks how the campaigns are performing. The ads tools are `execute_ads_query` and four companions: `get_ads_query_schema`, `get_ads_query_platforms`, `get_ads_query_materials` and `get_ads_query_list`.

**Step 2: profitability of the account.** The next question concerns the business as a whole. Four names begin with `get_account_profit_and_loss`:

- `get_account_profit_and_loss_summary`
- `get_account_profit_and_loss_summary_series`
- `get_account_profit_and_loss_breakdown`
- `get_account_profit_and_loss_breakdown_series`

**Step 3: profitability of products.** Narrowing the review to products leads to three other tools: `get_product_profit_and_loss_summary`, `get_product_profit_and_loss_breakdown` and `get_product_profit_and_loss_breakdown_series`.

**Step 4: stock.** Finally, the manager turns to inventory, for which two tools are listed. `get_inventory_values` is named for inventory values, and `get_fba_inventory_health_status` is named for the health status of FBA inventory.

Across its four steps, the review touches fourteen listed tools: five for ads, seven for profit and loss (four at the account level and three at the product level), and two for inventory.